The `Stop` entry in the `hooks/hooks.json` of `enterprise-devops`, the advanced Claude Code plugin example in the plugin-structure skill of Anthropic's plugin-dev plugin, shows that one matcher entry can hold several hooks. Under matcher `".*"` it lists `check-config.sh` with a timeout of 45 and `notify-team.sh` with a timeout of 30.

```json
"Stop": [
  {
    "matcher": ".*",
    "hooks": [
      {
        "type": "command",
        "command": "bash ${CLAUDE_PLUGIN_ROOT}/hooks/scripts/quality/check-config.sh",
        "timeout": 45
      },
      {
        "type": "command",
        "command": "bash ${CLAUDE_PLUGIN_ROOT}/hooks/scripts/workflow/notify-team.sh",
        "timeout": 30
      }
    ]
  }
]
```